**Q: Two data providers give me quite different revenue numbers for the same company. Am I right that Anthropic's comps skill treats a gap above 10% as a warning sign?**

That's correct. The comps-analysis skill in anthropics/financial-services lists significant differences between data sources, defined as more than 10% variance, as a data quality red flag in a comparable company analysis. It is one of three such flags. The second is inconsistent time periods, such as mixing quarterly and annual figures. The third is missing data without explanation. A revenue gap of over 10% between your two providers therefore falls under the skill's data quality warnings, which it lists separately from its valuation and comparability red flags.